`organization_role` is the field that sets a Claude Platform service account's role, with `developer` and `admin` among its values. In Workload Identity Federation (WIF), a federated token, which acts as a service account, may not write `admin` to this field. The limit covers new accounts, existing accounts and accounts that already have `admin`. Two routes can set the role: an interactive token, obtained from a person's own login, and the Claude Console.